A company selling a meeting-notes tool reaches Claude through several clouds, depending on where each customer buys. Its backend attaches a customer identifier to every call, and one shared test suite expects a wrong identifier to fail the same way everywhere.

That expectation doesn't hold for user profile IDs, which attribute requests to end customers. How the ID is checked depends on the platform, and some platforms check it on every request. On Microsoft Foundry deployments hosted on Anthropic, a request carrying the ID of a profile from a Claude API organization returns a `400` until the organization holding the Foundry resource is linked. Amazon Bedrock, on requests that can carry an ID, and Claude Models on Google Cloud (Google managed) return a `400` for a malformed ID, yet a success there doesn't prove the ID matches one of the company's profiles. The suite needs separate expectations per platform.